A lab's systems administrator is asked to prepare a fresh workstation so researchers can pull public sequencing data and ready it for analysis pipelines. He wants to know what must be installed and which outside services the machine has to reach.

The researchers will use the GEO/SRA data acquisition workflow of the nextflow-development skill, from the bio-research plugin in anthropics/knowledge-work-plugins. It lists two firm requirements: Python 3.8+ and network access to NCBI and ENA. Both services are involved in the workflow, which queries NCBI/SRA for study information and downloads FASTQ files from ENA.

Two Python libraries are optional. The `requests` library is optional but recommended, and `pyyaml` is optional and used for genome config. One command installs both:

```bash
pip install requests pyyaml
```